At a small clinic-scheduling startup, an architect proposes splitting the Claude API booking agent into several helpers and condensing its history as it goes. Logs show that a typical booking is a short conversation with three lookups in sequence. The Claude Cookbook's latency optimization guide (November 2, 2026) rejected such changes for an example agent of similar shape.

Background compaction, which compacts the conversation in the background so no turn waits on it, was ruled out because each task was one short conversation that never reached a compaction threshold. Subagents, which take on independent work, were ruled out because tasks were a few lookups in a row, not independent pieces. Programmatic tool calling was ruled out because tasks took few calls with small results.

Before building any of the three, the architect can compare conversation length, task independence, call count and result size against those reasons.